# Decision Guide: HIPAA-Ready Options for Claude

Anthropic offers HIPAA-ready options for two products, the Claude Platform and Claude Enterprise. Each route involves a BAA (Business Associate Agreement). Which one applies depends on how an organization uses Claude.

**If the organization is building Claude into its own products, the relevant product is the Claude Platform.** The Claude Platform gives developers access to the Claude API for building AI-enabled products, services, and agents. Healthcare customers on the Platform can sign a BAA, and Anthropic attaches no Zero Data Retention requirement to it. The next thing to check is feature coverage. Within the Messages API, the HIPAA-ready feature set includes prompt caching, web search, and structured outputs. Anthropic says that coverage is expanding over time.

**If the organization is deploying Claude to its employees, the relevant product is Claude Enterprise.** Claude Enterprise gives staff access to Chat, Claude Cowork, Claude Code, and company connectors. A HIPAA-ready configuration is available for it with a BAA from Anthropic. The order matters: once the configuration is enabled, the organization can process Protected Health Information (PHI) through Claude in accordance with HIPAA.

The two routes are described in different terms. For the Claude Platform, Anthropic names a HIPAA-ready set of Messages API features. For Claude Enterprise, it names a HIPAA-ready configuration that has to be enabled.